The MCP setting `mcp.max_result_bytes` defaults to `8388608` bytes (8 MiB) on a self-hosted Claude Managed Agents server and accepts values down to `1024`. It caps the portion of one MCP tool result that a session retains, and the server drops whatever lies beyond the cap. A larger number gains nothing for oversized responses, since the server refuses any response over 8 MiB regardless of the value. The matching environment variable is `CMA_MCP__MAX_RESULT_BYTES`.